**A colleague told me the environment key and the dispatcher's cert both run out after a year. Is that right? This is self-hosted Claude Managed Agents on Kubernetes.**

Only the environment key lasts a year. It is valid for 365 days. The certificate belongs to the dispatcher, the component that polls the server for work and gives each session its own sandbox pod, and it is valid for 825 days. Each one has to be renewed before it expires, so track two separate dates.

For the key, the server gives you a signal. During the key's last 30 days, it logs a warning on every request that uses the key. Search the server logs for lines that start with:

```text
environment key is within 30 days of expiry
```